**I've been treating `model` on `subagent_completed` as the model that wrote the subagent's answer. A colleague says that's not always true. Who's right?**

Your colleague. On Claude Code's `claude_code.subagent_completed` OpenTelemetry event, `model` is the model the subagent was resolved to run. The one that produced the final response is in `final_model`. The two differ after a switch in the middle of the run, a fallback being one example.

To attribute the final answer, use `final_model`. To find runs where a switch happened, use `model_swapped`, which reports whether more than one model served the subagent's requests.